**Our MCP server's certificate comes from an internal CA. I figured the tunnel proxy trusts the usual system CAs automatically, so what do I need?**

It doesn't trust them automatically: `upstream.tls.include_system_cas` defaults to `false`. In the Claude Enterprise MCP tunnel stack, every `https://` route in the `mcp-proxy` configuration needs one of two settings:

- `upstream.tls.ca_file`, which has no default, gives the path of a CA bundle that verifies `https://` routes. You must mount that bundle in the proxy's container.
- `upstream.tls.include_system_cas: true` makes the proxy trust public CAs plus any CA that you added to the image.

For an internal CA, point `ca_file` at a mounted bundle that holds it, or use `include_system_cas: true` if you already added that CA to the image.